"A major comeback" is how one founder summed up his return to shipping production code after a long break. He had written all of his company's code himself in a Stanford dorm room in 2013, then stopped coding while the company was scaling. By his account, the return came only once he was using Claude Code. The founder is Andy Fang, co-founder and CTO of DoorDash, speaking with Claude Code creator Boris Cherny in Anthropic's Office Hours series.